**Can I leave `ANTHROPIC_WORKSPACE_ID` out of my EKS deployment?**

*Our federation rule was just widened to cover more than one workspace. Does the pod's `env` block change?*

In your case the variable has to be there: `ANTHROPIC_WORKSPACE_ID` is required when the federation rule covers multiple workspaces. A pod that reaches the Claude API through Workload Identity Federation with a projected service-account token sets five variables, giving the token's file path and the rule, organization, service account and workspace IDs:

```yaml
env:
  - name: ANTHROPIC_IDENTITY_TOKEN_FILE
    value: /var/run/secrets/anthropic.com/token
  - name: ANTHROPIC_FEDERATION_RULE_ID
    value: fdrl_...
  - name: ANTHROPIC_ORGANIZATION_ID
    value: 00000000-0000-0000-0000-000000000000
  - name: ANTHROPIC_SERVICE_ACCOUNT_ID
    value: svac_...
  - name: ANTHROPIC_WORKSPACE_ID
    value: wrkspc_...
```

Replace each placeholder with your own value.